**Why a client should not block on the agent's reply**

Blocking until a reply appears can leave a Claude Managed Agents client waiting on something that never comes once async tools are enabled. Replies can land on either side of the end of open calls, or be held until a script produces output. To raise the odds of hearing back while scripts are open, explicitly request a report in a `user.message`. The gap exists because a response that starts or waits for a script might produce no `agent.message` event for its text.